Retrieve a Memory is a beta endpoint of the Claude API that fetches one memory out of a memory store. A memory is a text document kept at a path inside a store. The request uses the HTTP method GET, and the route contains the ID of the store followed by the ID of the memory:

```
GET /v1/memory_stores/{memory_store_id}/memories/{memory_id}
```

Each call addresses a single memory and returns it as a `BetaManagedAgentsMemory` object.